With `SELF_HOSTED_AGENT_PROXY_ACCEPT_INLINE_SECRETS` at `false`, Claude Code's self-hosted Agent Proxy itself refuses any saved secret, bundle rule header value, OAuth sign-in token, or token made from a saved key that it is sent. Two things keep working. The proxy still gets the Anthropic tokens it keeps, meaning the runner and session tokens that the Anthropic API accepts directly. Credentials that use a secret reference, a `secret:<id>` value naming an entry in the proxy's secrets file, also still work.